**Support desk answers for apps that offer Sign in with Claude**

These replies suit a support team whose product lets people sign in with their Claude account. The feature is a Beta Service, so details can change. "Offline access" below means the approval that lets the app keep its access after sign-in by refreshing tokens.

**"I pressed a logout button on claude.ai, and now your app wants me to sign in. Why?"**
Ask whether it was **Log out of all devices**. That action can make the app's next token refresh fail with `invalid_grant`, even though the user changed nothing inside the app.

**"Is something broken on your side?"**
Being signed out is the intended handling. Once a refresh gets `invalid_grant`, the app regards the person as signed out, and the way back is a new sign-in that approves offline access.

**"Why does your tablet app show a button instead of signing me back in?"**
This applies to apps that store tokens separately on every device. A new sign-in with offline access ends the user's tokens on their other devices, so such an app leaves the first step to the user. Warn them that their phone or desktop copy will ask for a sign-in later.

**"I don't want your app linked to my Claude account. Can I remove it myself?"**
Yes. On claude.ai, the user goes to **Settings > Account** and unlinks the app in the list titled **External apps you signed in to with Claude**. That ends their sign-in connection, the lasting link between the app and their account. Mention that it can't be undone: linking again takes another sign-in with offline access and creates a new connection.

The same claude.ai route is the fallback when an admin can't find the user's **Connection ID** in the Claude Console.